Year-ago sales for one SKU, meaning one individual stock item, are noisy, whereas the figures for a whole product category are not. An item with little sales history of its own is therefore better adjusted with its category's seasonal multiplier than with one computed from its own record. This preference for category-level factors is part of the seasonality guidance that Anthropic's Small Business plugin gives Claude in its inventory-planner skill.